**Q: We're a Vertex shop. I assumed the Managed Agents version of the commerce-agents demo deploys to Vertex like the other runtimes do. Is there a flag for that?**

No such flag exists. Managed Agents runs on Anthropic-operated infrastructure, so the Managed Agents path in Anthropic's commerce-agents repository has no GCP Vertex AI, AWS Bedrock, or Microsoft Foundry variant.

It works in two setups. The default is the Anthropic API. The other is an in-house gateway, reached through a pass-through proxy for the deploy script and the session endpoints. The deploy script takes its endpoint from `ANTHROPIC_API_URL`, which is the setting to change for the gateway case. If the agent has to run against Vertex AI, use the repository's Messages API or Agent SDK runtimes, both of which support it.